Not every Claude Platform vendor offering zero data retention (ZDR) should begin by sending application links. One that checks its customers' eligibility and marks them itself follows another route entirely. One that uses a cloud platform, or whose end users have no way to direct or prompt the model, should consider the guidance for that case beforehand. A customer that also wants Enterprise Frontier Safeguards is onboarded to it separately, though its ZDR still comes through the end-customer application path, where customers apply to Anthropic.